**The Claude Tag BigQuery connector in new and existing threads**

The Claude Tag BigQuery connector reaches threads differently depending on when they began. In a channel where the connector is on, new threads pick it up on their own. An existing thread is different: there, a user has to ask Claude to use the service by name, which in this case means naming BigQuery in the message to `@Claude`.